`sandbox_egress_restricted` is an error code paired with HTTP status 403 on Archive Workspace, the workspace-archiving endpoint of the Claude API's beta organization API. It appears as the value of `error.details.error_code` in the response body. Like any method of the Claude API, this endpoint can also return the general HTTP errors.